**An unrecognized permission value stops the handler**

Guessing at an unfamiliar permission could run a tool that shouldn't run. When a custom tool call in a Claude Managed Agents session with async tools arrives with `evaluated_permission` set to something other than `allow`, `ask` or `deny`, the Python reference client leaves the tool unexecuted and raises a `RuntimeError`. The check is limited to custom calls, which the handler identifies this way:

```python
is_custom = event.type == "agent.custom_tool_use"
```

Those are the calls whose code lives in the client. With `agent.tool_use` and `agent.mcp_tool_use` events the client executes nothing; it replies with a `user.tool_confirmation` if the permission is `ask` and otherwise takes no action.